**Questions and answers on conventions, naming and comments in anthropic-sdk-ruby reviews**

*What does the repository's REVIEW.md contain?* It contains review instructions for the Anthropic SDK for Ruby: what to report as "Important" alongside functional bugs, and what not to report.

*How is a breach of `CLAUDE.md` handled?* It is the first item on the Important list. The reviewer reports the violation and quotes the rule from `CLAUDE.md`.

*Which names fall under the casing rule?* The rule covers a new hand-written public name, parameter or option that contains a word in the wrong case.

*How are initialisms written?* In PascalCase and camelCase they must be in capitals, and REVIEW.md gives `APIKey` and `UserID` as examples. An initialism that starts a camelCase name is exempt from this requirement.

*What about product names?* One that isn't an initialism must keep its capitals. The example given is `GitLab`.

*Can a wrongly cased word ever go unreported?* Yes, in two situations. The name may override or implement an existing one, or it may be the same option on another client.

*When does a comment become a finding?* A comment that restates the code is reported as Important. So is a comment longer than three lines when the symbol it sits on is not public.

*Is a four-line comment on a public method reported for its length?* No, because the three-line limit in REVIEW.md is stated for symbols that are not public. The comment would still be reported if it restated the code.